**Session budget plus workspace spend limit**

A Claude Managed Agents session budget and a workspace spend limit are set together for agent loops in which a few runs are very costly. The budget's amount is given in cents, so "500" is $5. The workspace spend limit has a wider role on Claude Platform: it is the backstop for both kinds of cost lever, the free wins that keep quality unchanged and the tradeoffs that exchange cost for intelligence.